**One contract for two codebases: the shared package in the Canopy build plan**

Canopy is the JIRA-like project management app specified in `prompts/canopy/BUILD_PLAN.md`, a file in Anthropic's archived repository `anthropics/riv2025-long-horizon-coding-agent-demo`. Its monorepo holds a React single-page application served from S3 and CloudFront, Lambda handlers behind an API Gateway HTTP API, a single-table DynamoDB database and an AWS CDK stack. A fifth part, the `shared/` package, defines the API contract between frontend and backend.

That package is named `@canopy/shared`, and its main entry is `src/index.ts`. It holds Zod schemas, which the plan treats as the single source of truth for request and response types. Frontend and backend both import from it, and the plan says this makes contract mismatch impossible at compile time.

Under `shared/src/`, the `schemas/` folder has one file each for common, project, issue, sprint, board, comment and search schemas, plus an `index.ts` that re-exports them. The types in `types.ts` come from `z.infer<>` and are never written by hand. `endpoints.ts` is a route map giving method, path and request/response schemas. The plan supplies exact schemas and tells the agent to produce them as its first coding step, Phase 1. This excerpt comes from `common.ts`:

```typescript
export const ErrorResponseSchema = z.object({
  error: z.object({
    code: z.string(),
    message: z.string(),
    details: z.record(z.unknown()).optional(),
  }),
});
```

Four transport rules complete the contract. The base URL is provided through the `VITE_API_URL` environment variable at build time. All endpoints return JSON. Errors use standard HTTP status codes. CORS, the mechanism that controls which web origins may call the API, allows the CloudFront domain.